**I'm writing up how our Claude Managed Agents multiagent setup stores data. What can I say about ZDR, and which endpoints does the statement cover?**

Write that multiagent orchestration, a beta feature, is not eligible for zero data retention (ZDR). There is one exception, which is self-hosted Managed Agents under Legacy ZDR.

For storage, note that a session is a stateful resource. Its transcript persists until you delete it, so removing transcripts is a step that you take yourself.

Three endpoints fall under this data handling:

* `/v1/agents`
* `/v1/sessions`
* `/v1/environments`

If your deployment isn't self-hosted under Legacy ZDR, the exception doesn't cover it, and the accurate entry for your write-up is "not eligible."